**Q: Writing an agent loop isn't hard. What problem did Anthropic say Claude Managed Agents was solving?**

Anthropic's argument in the April 8, 2026 announcement was about everything around the loop. Shipping a production agent, it said, requires sandboxed code execution, checkpointing, credential management, scoped permissions and end-to-end tracing, which adds up to months of infrastructure work before users see anything. Teams also had to rework their agent loops for every model upgrade. Anthropic claimed that Claude Managed Agents, by combining an agent harness tuned for performance with production infrastructure, takes a team from prototype to launch in days rather than months. Its headline figure was getting to production 10x faster.